# Maintenance-window runbook: restarting self-hosted Claude Managed Agents on Docker Compose after a file store edit

Follow this runbook each time `files.store` changes in `compose.config.yaml`. That setting names the file store, which holds file contents for the Files API, a preview feature on self-hosted Claude Managed Agents.

**Clean the Compose terminal.** Left in place, these variables are passed by Compose to the server, which then uses their values for model calls.

```bash
unset ANTHROPIC_BASE_URL ANTHROPIC_API_KEY ANTHROPIC_AUTH_TOKEN
```

**Quiet the system.** Stop the clients, and confirm from a separate terminal that no session has the status `running`.

**Wait.** Idle sandboxes need time to save their memory store files. The wait is `CMA_SANDBOX_MAX_IDLE` plus 1 minute, or 2 minutes when the variable isn't set.

**Restart.**

```bash
docker compose stop sandbox
docker compose up -d --force-recreate cma-server sandbox
```

**Read the store test.** The server tests its store at startup.

```bash
docker compose logs cma-server | grep 'file store'
```

| Output | Meaning |
|---|---|
| `the file store works: the server wrote, read and deleted an object` | The store is ready. |
| `the file store failed its check` | Look at the `error` field on that line for the cause. |
| Neither line | Read the logs to find out whether the server started. |

**Read the sandbox log.** The output of `docker compose logs sandbox` should contain `sessions get their files under /mnt/session`.

**Reopen.** Start the clients only when both the store test and the sandbox check have passed.